Two underscores in a row inside a self-hosted Claude Managed Agents environment variable stand for a dot in the setting's key, and each dot is one level of nesting in the YAML settings file. To read `CMA_SERVER__ADDR` backward, drop the `CMA_` prefix and lowercase the rest, which leaves an `addr` key nested under a `server` section:

```yaml
server:
  addr: 0.0.0.0:8400
```

Written in dotted form, that key is `server.addr`.